**Q: Okay, we finally got through Step 6. Is there anything left in the code-migration skill from Anthropic's Claude Code Migration Kit, or are we finished?**

One phase remains. After the done-gate for Step 6 (match behavior) passes, with both counts documented as the kit's README describes for that step, the skill has Claude run `prompts/06-post-parity.md`. Claude collects the port markers and classifies them as fix-now or document-and-close. Each fix ships as its own flagged change, proved by a parity re-run. This post-parity phase ends at its own gate, a sign-off point like those of the earlier phases.